# Briefing: The Daloopa Plugin for Claude

Daloopa is a plugin in the Claude marketplace, with its listing at claude.com/marketplace/plugins/daloopa. The listing describes it as "Financial analysis skills powered by Daloopa's institutional-grade data," and it carries an "Add to Claude" button.

## What the plugin includes

Six skills come with the plugin, each named for the kind of analysis it covers:

1. `build-model`
2. `bull-bear`
3. `capital-allocation`
4. `comp-sheet`
5. `comps`
6. `dcf`

## The two skills described as Excel builders

Excel appears in the descriptions of two of the six skills.

The first is `build-model`, which builds a multi-tab Excel financial model. A financial model is a spreadsheet representation of financial figures and how they relate to one another, and "multi-tab" means the work is spread over several worksheets in one workbook.

The second is `comp-sheet`, which builds an industry comp sheet as an Excel model with deep operational KPIs. A comp sheet, short for comparables sheet, sets companies side by side so they can be compared. KPIs are key performance indicators, and operational KPIs are the ones that measure how a business runs.

These two Daloopa skills differ in what their descriptions emphasize. For `build-model`, the stated feature is the structure of the workbook, with its multiple tabs. For `comp-sheet`, the stated features are the industry scope and the depth of the operational KPIs.